A team building a multilingual support bot on the Claude API compares two system prompts in an eval, a test set run through the app and scored. To estimate spend, their script divides each string's length by a fixed number and calls the result tokens. The spreadsheet says prompt B is cheaper, but nobody is sure the figure can be trusted.

It can't. Token estimates based on string length are off by enough to reverse a cost comparison, so the "cheaper" prompt may really be the more expensive one. The Claude API already reports the real counts in the `usage` block of each response. The eval runner should copy four numbers from that block into every result row: input tokens, output tokens, cache-read tokens and cache-write tokens. The cost comparison between the two prompts is then built on those recorded counts.